`url_not_in_prior_context` does not always mean the URL is absent from the conversation. The Claude API's web fetch tool returns this code both for an address that never appeared earlier and for one that appeared only in sources excluded by `url_sources`, the optional parameter that turns off or filters URL origins. For instance, with `server_tool_results` set to `{"type": "none"}`, a link seen solely in a web search result produces this error when fetched.